**Is there a flag or key that decrypts the advisor's guidance so I can check its quality myself?**

Readability comes from the model you pick. With the Messages API advisor tool (in beta), encrypted advice in an `advisor_redacted_result` can be read by the executor model but not by your application. To see the words, name a plaintext advisor, which returns `advisor_result` with a `text` field:

```json
{
  "type": "advisor_20260301",
  "name": "advisor",
  "model": "claude-opus-4-8"
}
```

Claude Opus 4.7, Claude Opus 4.6, Claude Sonnet 5 and Claude Sonnet 4.6 are the other plaintext advisors. Your executor has to accept the one you choose, and some executors accept only advisors that return encrypted advice. With one of those, reading the advice means changing the executor too.